A follow-up email, client recap, internal update, brief, decision log, evidence pack or ticket can be drafted from Grain meetings as work product that is ready to send, according to a Claude marketplace listing. The plugin in that listing is Meeting Memory by Grain, and the component that handles this drafting is called follow-up.